**No runs open, session idle, work possibly unfinished**

An empty set of open runs plus an idle session looks like completion, but in Claude Managed Agents (beta) the stop reason decides. When a dynamic workflow run ends, the server gives the agent an ending notice, and the work is not done before the agent reads it. Some idles carry no information about that step: they occur when a thread waits on the client, when the budget is hit, or when the agent gives up on an error. Their stop reasons are `requires_action`, `budget_reached` and `retries_exhausted`.